**Q: Reviewing a PR that creates cloud environments for Managed Agents. What should I insist on for outbound access?**

Insist on two things. First, every environment create request must set `networking` (C#, Go: `Networking`) explicitly. In Claude Managed Agents (beta), a create request that omits it might get `unrestricted` networking, so don't accept code that relies on a default.

Second, the networking type should be `limited`, with `allowed_hosts` (Java, PHP: `allowedHosts`; C#, Go: `AllowedHosts`) holding only the hosts the agent needs. In the Python SDK, the `config` passed to `client.beta.environments.create` should look like this:

```python
config={
    "type": "cloud",
    "networking": {
        "type": "limited",
        "allowed_hosts": ["help.example.com"],
    },
}
```

On Amazon Bedrock, some security settings are unavailable or have other defaults, so check the differences there first.